**Decision guide: where does a piece of prompt text belong in a commerce-agents agent?**

The reference agents in anthropics/commerce-agents sort prompt material by how often it changes, following the commerce-prompt-caching skill of the commerce-builder plugin.

*Is it identical for the whole life of a deployment?* Then it belongs in the static system text. `build_static_system(config, skills)`, in each role's `prompt.py`, renders the agent's identity, the most-turns rules, the fence notice and the skill index from the config and the installed skills.

*Is it a tool?* Then `build_tools` in the role's `tools/registry.py` emits it. Built-ins come first in a fixed order, followed for the merchant by `run_analysis` when it is enabled, and the `load_skill` enum is sorted. Extensions follow in the order given, and `web_search` comes last when enabled. All registered tools ship with every request; whether a call can be served is settled by the executor when the call arrives.

*Does it change per request?* Then it goes in the context message. `build_dynamic_context(...)` renders it once per turn inside the role's data fence. For shopping that means preferences, memory facts, the cart, the page, the account block and the time; for the merchant, the store context, memory facts and the time. Backend context blocks carry their own size cap, and `context_clock` renders the clock to the hour. `context_message(...)` wraps the text as a system-role message, which the turn loop appends to `messages` after the user's message and leaves there.

The skill gives the reason for this sorting. Per-request bytes in the static block or tool list would break that cached span on every request and invalidate the thinking blocks the model signed over the conversation. In a message, they leave the conversation append-only, so each turn reads all prior messages, earlier context messages among them, from cache.